**We're drawing a permissions matrix for each prefix in our EFS bucket. What goes in the `review-responses/` row for the review role?**

Mark it read and list, with nothing under write or delete. In a customer-held Amazon S3 bucket for Claude Platform's Enterprise Frontier Safeguards (EFS), `review-responses/` holds the customer's responses. Anthropic's review role has `s3:GetObject` on those objects and `s3:ListBucket` for that prefix. It cannot write, change or delete a response.

Add one footnote to the row. Anthropic labels each session of the role with a source identity that names its job, and a session labeled `anthropic-efs-review-removal` gets no access to responses: it cannot read or list them. The read and list statements apply to the role's two other identities, `anthropic-efs-review-cases` and `anthropic-efs-review-responses`.